**Q: What does `/validate-data` actually go through before I send an analysis out?**

The `/validate-data` skill, part of the data plugin in Anthropic's knowledge-work-plugins GitHub repository, includes a pre-delivery QA checklist meant to be run before any analysis is shared with stakeholders. It has four groups. Data quality checks come first. Calculation checks then look at aggregation logic, denominators, date alignment, joins, metric definitions and subtotals. Reasonableness checks ask whether the numbers are plausible, whether trends are continuous and whether key figures match other known sources. Presentation checks cover chart accuracy, number formatting, title clarity, transparency about caveats and reproducibility. The skill is invoked with the analysis as its argument:

```
/validate-data <analysis to review>
```